"Destructive AI tools" is a team-level switch in SuperBooks, the bookkeeping software for freelancers and small teams. It governs the destructive operations of the SuperBooks connector for Claude, which are deletes and voiding invoices. The switch is OFF by default. It applies in addition to the credential's scope, so those operations need both the granted scope and the switch turned on.